**I came across the system prompt Anthropic published for Claude Fable 5. A coworker insists it's a template meant for API developers. Is that what it is?**

Your coworker has the wrong idea about where it comes from. The published text is the system prompt that Claude Fable 5 runs with on claude.ai and in the Claude apps. Treat it as a record of the instructions the model works under in those products.

For guidance on writing your own prompts for `claude-fable-5`, the better resource is "Prompting Claude Fable 5", which gives model-specific advice for long-horizon and agentic work: https://platform.claude.com/docs/en/build-with-claude/prompt-engineering/prompting-claude-fable-5. The claude.ai prompt itself is at https://platform.claude.com/docs/en/release-notes/system-prompts/overview#claude-fable-5.